A paralegal compiling a timeline already has the date for the European Union's data transfer arrangement with the United States. He still needs the British and Swiss counterparts, and a way to confirm transfers that depend on an official finding of adequacy.

Anthropic's claude-for-legal repository includes the privacy-legal plugin, whose Privacy Currency Watch file (last verified 2026-05-10) supplies both dates. By its account, the UK-US Data Bridge has been in force since October 2023, and the Swiss-US DPF (Data Privacy Framework) since September 2024. For any cross-border transfer that relies on an adequacy decision, the file says to check the EU Commission's current adequacy list. It counts cross-border transfers among the areas most likely to have moved since model training, so the paralegal should verify the dates too.